"Confirm Event Processing Semantics", step 5 of the WebSockets runbook in the partner-built Zoom plugin for Claude, deals with how an application handles the Zoom events it receives. It advises treating assumptions about event ordering carefully, making event handlers idempotent so that processing an event again has no additional effect, and logging event IDs and delivery timestamps. The plugin is part of the anthropics/knowledge-work-plugins repository on GitHub.